Independent auditing for SOC2 compliance covers both of the providers that check the age of Claude users. A person who verifies being 18 or over in order to continue using Anthropic's consumer product therefore deals with an audited third party, whichever of the two runs the check. The audited age verification providers are Yoti and Persona.